**Reference card: Anthropic client SDKs by language**

Each row gives the package to depend on, its latest listed version, and what is characteristic of that SDK for the Claude API.

| Language | Package | Version | Characteristics |
| --- | --- | --- | --- |
| Python | `anthropic` (PyPI) | `2.25.0` | Sync and async clients, Pydantic models |
| TypeScript | `@anthropic-ai/sdk` (npm) | `1.25.0` | Node.js, Deno, Bun, browsers |
| C# | `Anthropic` (NuGet) | `13.25.0` | .NET Standard 2.0+, `IChatClient` integration |
| Go | `github.com/anthropics/anthropic-sdk-go/v2` | `2.27.0` | Context-based cancellation, functional options |
| Java | `com.anthropic:anthropic-java` | `3.27.0` | Builder pattern, `CompletableFuture` async |
| PHP | `anthropic-ai/sdk` (Packagist) | `1.25.0` | Value objects, builder pattern |
| Ruby | `anthropic` (RubyGems) | `2.25.0` | Sorbet types, streaming helpers |
| Rust (beta) | `anthropic` (crates.io) | `0.5.0` | Async client, typed requests and errors |

Three rows share the lowercase name `anthropic`, so the registry is what tells them apart: PyPI means Python, RubyGems means Ruby, and crates.io means the beta Rust SDK. The TypeScript and PHP names look alike too, and the leading `@` marks the TypeScript package.

Version numbers repeat across languages without marking the same package. Python and Ruby are both at `2.25.0`, and TypeScript and PHP are both at `1.25.0`. The builder pattern also shows up twice, in Java and in PHP.

The `ant` CLI is a command-line tool and not a client SDK, and its latest listed version is `2.24.0`. All nine version numbers are served in machine-readable form as JSON at `https://platform.claude.com/docs/sdk-versions.json`.